**Q: Since the bash tool and the text editor tool both come from Anthropic, can I assume their Claude API entries take identical fields?**

No. They share a declaration style, but each has its own set of accepted fields. Both are Anthropic-schema client tools, and you add one to a request by putting an entry in the top-level `tools` parameter and identifying it with a date-versioned `type`, meaning a `type` value that carries a date as its version. That style differs from a user-defined tool, which you describe yourself with `name`, `description` and `input_schema`. What else a bash entry or a text editor entry accepts is specific to that tool, so check the fields for each one separately before copying an entry from one to the other.